Lucía, an engineer at a publishing house, has just moved her team's chat bot from her laptop to a cloud host. She wants to know what else must be true before editors can rely on it.

According to the Zoom plugin's chatbot setup example in Anthropic's knowledge-work-plugins repository, a production Zoom Team Chat bot has three requirements. Its endpoint must use HTTPS, which the example marks as required for production. Its URL must be publicly accessible. And the Bot Endpoint URL in Zoom Marketplace must be updated to the production URL.

The third requirement matters because that setting is the address to which Zoom sends the bot's events. During local testing it held an ngrok address such as `https://abc123.ngrok.io/webhook`. Lucía finds the field in her app under **Features** → **Team Chat Subscription** and replaces the ngrok address with the production one.